**Q: Our presenters often play video clips while screen sharing through the Zoom Video SDK for Web. Is there a setting for sound and for video-heavy content?**

There is one for each. The `ScreenShareOption` interface, documented in the API reference of the partner-built Zoom plugin, has three fields, and every one is an optional boolean. `secondaryAudio` shares with audio, and `optimizedForVideo` optimizes the share for video, so those two fit a presenter who plays clips. The third field, `requestReadReceipt`, requests a read receipt. Screen sharing itself starts with the Stream method `startShareScreen(canvas, options?)`, whose second argument is optional.

```typescript
interface ScreenShareOption {
  requestReadReceipt?: boolean;  // Request read receipt
  secondaryAudio?: boolean;      // Share with audio
  optimizedForVideo?: boolean;   // Optimize for video
}
```